**One advisor request, annotated field by field**

This fragment of a Claude API request enables the advisor tool (beta, server-side), which lets the model writing the response consult a more capable one. Other request fields are left out.

```json
{
  "model": "claude-sonnet-4-6",
  "tools": [
    {
      "type": "advisor_20260301",
      "name": "advisor",
      "model": "claude-opus-5-6",
      "caching": {"type": "ephemeral", "ttl": "5m"}
    }
  ]
}
```

**Outer `"model": "claude-sonnet-4-6"`.** At the top level, `model` identifies the executor, the model that does most of the generation.

**`"type": "advisor_20260301"`.** This exact string, date suffix included, is the advisor tool's type.

**`"name": "advisor"`.** The tool's name is the plain word `advisor`, without the suffix.

**Inner `"model": "claude-opus-5-6"`.** The same key inside the tool entry identifies the advisor. Position alone tells the two `model` fields apart, so changing the advisor means editing the nested one. This particular value carries a condition: Claude Opus 5.6 requires data retention. For an organization that doesn't meet that requirement, the request fails with `400 invalid_request_error`, and the nested value should be `claude-opus-5-5` instead. Both are valid advisors for a `claude-sonnet-4-6` executor.

**`"caching": {...}`.** This optional object controls caching of the advisor's own prompt and is written in the same shape as a cache breakpoint, with `"type": "ephemeral"` and a `ttl` (time to live). The `ttl` may be `"5m"` or `"1h"`. Since `"5m"` is the default, the value in the fragment spells out what would apply if `ttl` were absent.